**Design note: using Claude in Chrome for the verify step of a web project**

*Context.* A developer builds a web app with Claude Code in the terminal and deploys it to a URL that Claude can reach. Testing and verification then happen in Google Chrome through Claude in Chrome, the browser extension available on paid Claude plans. This note records three choices about that browser step.

*Let Claude read the console.* Claude in Chrome can read browser console output, including errors, network requests, and DOM state. The developer therefore asks Claude to inspect that output, which helps identify and debug issues without leaving the browser.

*Group the tabs under test.* Claude has a designated tab group, and it can manage multiple tabs simultaneously. The developer drags the app's login page, dashboard, and settings page into that group. Claude can then view and interact with all three at once, so nobody has to flip between tabs to compile what each one shows.

*Run long checks in the background.* Complex, multi-step workflows continue while the developer moves to other tabs. This holds only as long as Chrome is open, so the browser stays running during a check. Notifications are enabled so that an alert arrives when Claude requires permission or completes the task, leaving the developer free to focus on other work in the meantime.

*Known risk.* The extension interacts directly with websites on the user's behalf. Safety classifiers are in place, but it is still risky.